A nurse educator joins a hospital training team that uses a Claude Team plan. Her manager says, "I gave you access to the curriculum workspace," but she has no idea where to look. Meanwhile, the manager needs to take a colleague who changed departments off the same workspace.

Both needs are covered by the collaboration features of classic Claude projects on Team and Enterprise plans. The educator can open the "Shared with me" tab, which shows projects that others have shared with her. She can also check her inbox, because an email notification goes out when someone shares a project with her.

The manager created the project, and project creators can modify permissions or remove access as needed. He can remove the colleague, or move her from "Can edit" to "Can view". Projects on the new version (beta) can't be shared with other members.